Throughout the day, Renée collects work for her online shop's codebase: a customer's bug report, three chores, a note that the payment provider changed, a half-formed idea about search. Her habit is to park them in a notes file and open a separate Claude session for each one at night.

A project in Claude Code replaces that routine. Projects are in public beta on Pro, Max, Ultra, Team, and Enterprise plans. Renée gives Claude work through the project conversation, sending tasks singly or several at once, along with updates and loose thoughts as they occur to her. Claude routes each message. The work itself happens in threads, which run in parallel and report back. Each thread is a cloud session unless she lets Claude run it on her computer, and cloud threads keep going after she closes her laptop.